**Q: I'm building an MCP client and want to find out when a resource updates or a list changes on the server. How do I get told?**

Send a `subscriptions/listen` request. In the Model Context Protocol (MCP) specification, revision 2026-07-28, this is the Subscribe and Notify pattern, which exists for change notifications such as list changes and resource updates. The server's reply to `subscriptions/listen` is a long-lived stream that carries the notification types you requested.

The client has to take this step itself, as every interaction in this revision begins with the client. The stream's state is also scoped to that request, so if the underlying channel is lost, your client re-issues `subscriptions/listen`.